**What does `inference_geo` do in Claude Managed Agents, and does it only count at agent creation or per session too?**

`inference_geo` pins the geography that serves the agent's model requests. It is a field of the `model` config object in Claude Managed Agents (beta), and it takes one of two values, `"us"` or `"global"`. It counts in both places. Set it in `model` on agent create, or set it in a per-session `model` override, where it is also applied. The override travels in an `agent_with_overrides` object on session create and affects that session only. In Python:

```python
agent={
    "type": "agent_with_overrides",
    "id": "agent_abc123",
    "model": {"id": "claude-opus-5-6", "inference_geo": "us"},
}
```

A `model` override does not carry over the agent's `effort`, so add `effort` there if you want a specific level.